# How to edit a SKILL.md body paragraph by paragraph

This procedure shortens an Agent Skill, the instructions Claude reads from `SKILL.md`.

**1. Recall who else needs the space.** Treat the context window as a public good. A Skill shares it with the user's actual request, the system prompt, the conversation history and other Skills' metadata. `SKILL.md` arrives on demand, but once it is in, every token contends with that material.

**2. Set the default.** Assume Claude is already very smart. Keep only context it lacks.

**3. Question each piece.** Take a verbose "Extract PDF text" section of roughly 150 tokens:

- A sentence defining PDF as a common file format. Ask, "Can I assume Claude has this information?" Yes, so cut it.
- A passage on why pdfplumber beats the many other libraries. Ask, "Does this paragraph justify its token cost?" Naming the library is enough.
- A reminder to install it with pip first. Ask, "Does Claude really need this explanation?" The concise version assumes Claude knows how libraries work.

All three questions can be put to any passage.

**4. Keep the choice and the code.** What remains is one line and a Python snippet, approximately 50 tokens:

````markdown
## Extract PDF text

Use pdfplumber for text extraction:

```python
import pdfplumber

with pdfplumber.open("file.pdf") as pdf:
    text = pdf.pages[0].extract_text()
```
````